**Keeping localhost access when adding an origin to the MCP Inspector**

Adding a LAN origin to the MCP Inspector's allow-list can drop the loopback origins that worked before, since a custom list overrides the defaults entirely. To browse from both the local machine and `192.168.1.50`, spell out all three origins, separated by commas:

```
ALLOWED_ORIGINS=http://localhost:6274,http://127.0.0.1:6274,http://192.168.1.50:6274
```

No defaults are merged in, so whatever `ALLOWED_ORIGINS` contains is the complete list.